**`write:plugins` is bound to its key's organization**

The `write:plugins` scope on an Enterprise Admin API key works only on the organization where that key was created. This affects a Plugins API pilot rollout in a Claude Enterprise account with several linked organizations, since the rollout looks up a group with `read:rbac_groups` and then changes installation settings with `write:plugins`. Two arrangements work: a single key created in the organization holding the plugin and given both scopes, or a second key created there for the steps that write.